# Reference card: memory stores in self-hosted sandboxes

**What it is.** In Claude Managed Agents, a memory store is a collection of memories that a session attaches and the agent works on as files. On a self-hosted environment, a worker that you run downloads each store into the sandbox and syncs the agent's changes back.

| Property | Value |
| --- | --- |
| Platform | Claude API |
| API | Managed Agents |
| Status | Beta on every model |
| Required beta header | `managed-agents-2026-04-01` |
| Zero data retention (ZDR) | Not eligible, with one exception |
| HIPAA | Not eligible |
| Endpoints under this data-handling status | `/v1/agents`, `/v1/sessions`, `/v1/environments` |

**Status.** Model choice doesn't affect maturity. A session on `claude-opus-5-5` and a session on `claude-haiku-5-5` both use the feature as a beta.

**Header.** Beta headers give access to features before they become part of the standard API. Requests that use these memory stores must carry `managed-agents-2026-04-01`.

**ZDR.** The single exception is self-hosted Managed Agents under Legacy ZDR. Outside that case, Managed Agents isn't eligible.

**HIPAA.** The exclusion has no exception. It applies to all Managed Agents sub-features, and memory stores in self-hosted sandboxes are one of them.

**Transcripts.** A session is a stateful resource, so its transcript persists until you delete it.